**Q: How can I find out where in Slack a Claude Tag Bundle is attached, and will the list be complete?**

Use List Bundle Targets. In the Claude Tag API, a Bundle Target represents a Bundle's attachment to a Slack channel or a Slack workspace. The endpoint lists the channels and workspaces the Bundle is attached to, newest first by `created_at`:

```
GET /v1/organizations/claude_tag/bundles/{bundle_id}/targets
```

The list is limited by ownership. It includes only channels and workspaces that the organization owns. If the Bundle is attached to anything else, there is no Bundle Target for that attachment, so it will not appear in the results.